To keep full order history out of a support agent's prompt, Anthropic's example code delegates the lookup to a second agent and injects just two details, order status and purchase date:

```python
class SupportAgent:
    def handle_issue(self, user_message: str):
        if needs_order_info(user_message):
            order_id = extract_order_id(user_message)
            # Get only what's needed, not full history
            order_summary = OrderLookupAgent().lookup_order(order_id)
            # Inject compact summary, not full context
            context = f"Order {order_id}: {order_summary['status']}, purchased {order_summary['date']}"

        # Main agent context stays clean
        messages = [
            {"role": "user", "content": f"{context}\n\nUser issue: {user_message}"}
        ]
        response = client.messages.create(
            model="claude-sonnet-5-5",
            max_tokens=2048,
            messages=messages
        )
        return response
```

The lookup runs as a separate API call that has its own messages and an order-details tool, and only a summary comes back:

```python
response = client.messages.create(
    model="claude-sonnet-5-5",
    max_tokens=1024,
    messages=messages,
    tools=[get_order_details_tool]
)
# Returns only essential information
return extract_summary(response)
```

That second call belongs to `OrderLookupAgent`, which pairs with `SupportAgent` to demonstrate context isolation in Anthropic's "Building multi-agent systems: When and how to use them" (January 23, 2026).